**Q: My subagent needs to read a folder of documents. I figured there'd be a data-path parameter on the agent, but I can't spot one in the Cookbook's specialist-team example. How does it know where to look?**

The system prompt tells it. In the Claude Cookbook multiagent recipe for Claude Managed Agents (beta), each file-reading specialist's prompt names the path to its data. The case-study picker's prompt opens with:

```
The case study library is in /mnt/user-data/case_studies/. Each file is one customer story.
```

The pricing modeler's prompt begins:

```
Pricing rules are in /mnt/user-data/pricing_rules.md.
```

The recipe's Python code uploads the files with `client.beta.files.upload` and gives each one a `mount_path` that matches those locations, such as `/mnt/user-data/pricing_rules.md` for the rules.